Turning a GitHub issue into a full-stack application through an autonomous agent is the job of a system that combines AWS Bedrock AgentCore with the Claude Agent SDK. That system is called the Long-Horizon Coding Agent Demo, and its code sits on GitHub at anthropics/riv2025-long-horizon-coding-agent-demo, an archived repository whose contents are offered as-is for reference.